**The `page` parameter and `next_page` for Claude Academy enrollments**

`page` selects the following page of results from the Admin API endpoint that lists Claude Academy enrollments. Its value is the `next_page` of the previous response, and it has to be sent with the same filters and order as before. On the last page, `next_page` is `null`. Below, `{next_page}` stands for the value from the first response:

```http
GET /v1/organizations/academy/enrollments?order=asc
GET /v1/organizations/academy/enrollments?order=asc&page={next_page}
```